**Q: I manage a small team and care most about the forward-looking part of a review. How does the manager template in Anthropic's HR plugin handle growth plans and pay?**

A: The manager review template of the `performance-review` skill, in the human-resources plugin of anthropics/knowledge-work-plugins, ends with two sections for this. The Development Plan is a table that lists a skill, the employee's current level, the target level and the actions to get there:

```markdown
### Development Plan
| Skill | Current | Target | Actions |
|---|---|---|---|
| [Skill] | [Level] | [Level] | [How to get there] |
```

The Compensation Recommendation comes last. It names one of four options, which are promotion, equity refresh, adjustment or no change, and the template asks for a justification with whichever one you choose.